**When a tag doesn't appear on an upgraded project**

If a tag written over the API is missing from an upgraded Claude project, check which ID the request used. Tags written against the project's classic ID remain on the classic project and aren't carried over to the upgraded one. This behavior belongs to Update Project Tags (`POST /v1/organizations/apps/projects/{claude_project_id}/tags`), in the Admin API for project tags that is in beta for eligible Claude Enterprise organizations.